**`memory_versions.redact` in the Python SDK**

`client.beta.memory_stores.memory_versions.redact()` is the Python method that redacts a memory version in a Claude Managed Agents memory store (beta). The version ID is the first argument, and the store's ID goes in `memory_store_id`. A memory version is an immutable snapshot of a memory, and redaction scrubs its content while preserving the audit trail. The target cannot be the current head of a live memory.

```python
client.beta.memory_stores.memory_versions.redact(
    version_id,
    memory_store_id=store.id,
)
```